# Following one session's inputs into a self-hosted sandbox

An agent in Claude Managed Agents (beta) may need source files, tools, skills and memory before it can work. When Anthropic runs the container (a `cloud` environment), Anthropic delivers them. The walkthrough below traces how each arrives in an environment created like this with the Python SDK:

```python
client = anthropic.Anthropic()

environment = client.beta.environments.create(
    name="self-hosted", config={"type": "self_hosted"}
)
```

**At session creation.** The only resource type that this environment accepts is `memory_store`. A `file` or `github_repository` resource produces a 400: "Environment env_... is a self-hosted environment. `resources` are not supported with self-hosted environments." Deployments that target the environment obey the same rule. The caller therefore records where the inputs live, as pointers in `sessions.create(metadata={...})`.

**Before dispatch.** Your orchestrator reads those pointers and fetches the files or clones the repository. Anthropic mounts these resources only into `cloud` containers.

**In the worker: tools.** The worker is your process that executes tool calls, and it brings the built-in tools with it, whether as the `EnvironmentWorker` default, `beta_agent_toolset(env)` or the `ant` CLI's fixed set. On `cloud` the equivalent is `agent_toolset_20260401`.

**In the worker: skills.** Given a `client` and a `session_id`, `EnvironmentWorker` or `AgentToolContext` places the agent's skills in `{workdir}/skills/`. A `cloud` environment downloads them with no action from you.

**In the worker: memory.** The Python, TypeScript or Go `EnvironmentWorker` downloads each attached store to `/mnt/memory/<store-name>/` and syncs it on an interval. This differs from the live FUSE mount that `cloud` sessions get at `/mnt/memory/<name>/`. Self-hosted sessions on Claude Platform on AWS and on Claude Models on Google Cloud (Anthropic managed) cannot use memory stores.